**Q: What does `gate.yml` in the pr-review-crew quickstart actually verify, and when does it run?**

The hard gate in Anthropic's pr-review-crew, which has your own GitHub App set the approval check `review-crew / people`, always runs from the default branch. It runs when each review run starts, while the check waits, and again after that run ends.

It checks the review run's file, pull request, branch and head. It works out the critical areas, where a change needs two approvals, again for itself, from the default branch and GitHub's own list of changed files. A changed base is treated as doubt. The gate also never lowers the App's earlier count of how many people must approve.